The Rate Limits API lets code work with Claude API rate limits. On the read side, it returns the current rate limits for the organization and for its workspaces. On the write side, it sets workspace rate limits, the caps placed on individual workspaces to protect against overuse. A workspace limit can't raise the organization's limits, and per-workspace rate limit configuration is not available on Claude Platform on AWS.